**Q: `uv` runs fine in my terminal, so `"command": "uv"` is always enough in the Claude for Desktop config, right?**

Not always. For a Model Context Protocol (MCP) server entry in `claude_desktop_config.json`, the `command` field may need the full path to the `uv` executable in place of the bare name. Find that path with the command for your platform:

```bash
# macOS/Linux
which uv
```

```powershell
# Windows
where.exe uv
```

Put the printed path in `command`, and leave `args` unchanged (for the Python weather server, that is `--directory`, the absolute project path, `run` and `weather.py`). Then save the file and restart Claude for Desktop.